When one Slack channel behaves differently from its sibling channels under Claude Tag, the cause may not be on that channel's page. An empty `Environment` setting on the channel doesn't mean no environment applies, because its sessions can use the cloud environment chosen on the workspace's page or the Slack page, the organization-wide root. Check those two pages as well. The same upward lookup applies to the Advanced settings left on `Inherit`, the value that follows the parent scope.